An elevator-simulation studio gives its programmers Claude Code through Claude Enterprise. A newly hired engineer recalls that her previous employer's API contract stopped prompts from being kept, and she wonders whether the same contract is what to ask for here.

Claude Enterprise has its own route to zero data retention (ZDR), the arrangement that keeps prompts and responses from being stored at rest after a response returns, apart from legal and misuse exceptions. The offering is named ZDR for Claude Code on Claude Enterprise. It is separate from the Claude API's Legacy ZDR arrangement, and it takes effect when Anthropic has enabled it for the organization. The engineer should open code.claude.com/docs/en/zero-data-retention, which lists the disabled features and explains how to request enablement. If metrics logging is on in Claude Code, productivity data such as usage statistics stays exempt and may be retained.